Because the iMessage plugin for Claude Code reads a user's personal Messages database, `chat.db`, it needs a rule for texts from people who are missing from the `allowFrom` list. By default that rule is `"allowlist"`, under which such texts are dropped silently. Texting oneself is exempt, and gets through under any value. The rule is stored in `~/.claude/channels/imessage/access.json` under the key `dmPolicy`.

```jsonc
// Self-chat bypasses regardless.
"dmPolicy": "allowlist",
```